**In my Python Agent SDK app a response sometimes starts and then goes quiet. I'd like it dropped after 60 seconds of silence. Which switch do I turn on?**

The mechanism is already on, but 60 seconds isn't available. Claude Code's stream watchdog aborts a request when the response headers have arrived and the body then stops streaming, and it's enabled by default for all providers. Its timeout, `CLAUDE_STREAM_IDLE_TIMEOUT_MS`, defaults to `300000` milliseconds and is clamped to that minimum, so you can raise it but not lower it. What Claude Code does after the abort depends on how far the response had progressed.

To disable the watchdog entirely, set `CLAUDE_ENABLE_STREAM_WATCHDOG=0`:

```python
from claude_agent_sdk import ClaudeAgentOptions

options = ClaudeAgentOptions(env={"CLAUDE_ENABLE_STREAM_WATCHDOG": "0"})
```